"That export was made in another organization" appears when you import a Claude Desktop zip file in Claude for Government and the file wasn't exported in the tenant you're signed in to. The zip file is the export used to move Claude Desktop data from one computer to another. To continue, choose a zip file that was exported in your own tenant.